`org_sso_add_initiated` in Claude Enterprise audit logs marks the start of an attempt to add single sign-on (SSO) for the organization. `org_sso_toggled` records SSO connections being toggled, with `sso_enforced` showing whether SSO is enforced. `org_jit_toggled` records JIT provisioning being toggled. Three events apply to the `sso_connection` entity: `org_sso_connection_activated` for a new connection, and `org_sso_connection_deactivated` and `org_sso_connection_deleted` for a previously existing one.